An edit prepared from an old copy of a document can be refused instead of applied in a Claude Managed Agents (beta) memory store. The caller states the content hash that it expects the memory (the stored text document) to have, and a mismatch yields `409` `memory_precondition_failed_error`. The optional field for this check is `precondition`, and UpdateMemory is the sole memory operation that takes it, so it has no place on a create request.

```
POST /v1/memory_stores/{memory_store_id}/memories/{memory_id}

{"content": "...", "precondition": {"type": "content_sha256", "content_sha256": "..."}}
```